**For portability I want to pin an Opus version that handles browser use on bedrock-runtime, Claude Platform on AWS, and Foundry hosted on Azure alike. What are my candidates?**

You have three: Claude Opus 5.5, Claude Opus 5, and Claude Opus 4.8. Each is listed for the browser use tool through the Messages API on Amazon Bedrock (bedrock-runtime), Claude Platform on AWS, and Microsoft Foundry (hosted on Azure).

Claude Opus 5.6 is the one to leave off. Amazon Bedrock (bedrock-runtime) and Claude Platform on AWS both list it for the tool, but Microsoft Foundry (hosted on Azure) does not. If you later drop the Azure-hosted deployment, Claude Opus 5.6 becomes a valid pin for the remaining two platforms.